Before restricting his gateway to the office and VPN address ranges, Felipe, a systems administrator at an architecture practice, starts collecting the addresses that his container platform's health checks come from. He fears that the checks will be blocked and every instance marked as failed.

With Claude apps gateway, that list is unnecessary for the probes. The `access_control.allow_cidrs` setting is the gateway's allow list of address ranges, and both health endpoints are exempt from it:

* `GET /healthz`, used as the liveness probe
* `GET /readyz`, used as the readiness probe, which verifies that the store is reachable

Probes keep working on a locked-down listener, so Felipe can fill `access_control.allow_cidrs` with the ranges his developers connect from and leave the probe configuration as it is.